Image limits apply strictly to the browser use tool (`browser_toolset_20260801`), because the Claude API doesn't downscale toolset images. A `screenshot` or `zoom` image is rejected if it exceeds your model's image size limits, or the stricter per-image limit that takes effect once a request holds more than 20 images. Resize images before you return them. Claude's coordinates then need scaling back up by the inverse of your resize factor before they are dispatched to the browser. This Python example assumes screenshots were halved:

```python
factor = 0.5
x = round(target["x"] / factor)
y = round(target["y"] / factor)
```